**Questions and answers: reading the results of a Claude agent eval**

*Variant B passes more cases than variant A. Is that enough to ship it?*

Rarely. Teams building on the Claude API are usually asking what quality they can get for what cost and latency, and a pass rate covers one third of that. A good report lists performance next to quality for each variant, with absolute numbers first, so that the quality-versus-cost and quality-versus-latency trade-offs can be read directly. Each of those numbers should describe the model under test and not the test rig around it.

*The report priced every row at one rate per token. Does that matter?*

It does. Cost has to come from the tokens recorded for each row and the model that row really used, with that model's cache rates included. Cache-read pricing varies from model to model, so one assumed figure cannot be right for all rows.

*Variant B is also cheaper and faster. Can both gains be trusted?*

Look first at cache-read share, the portion of tokens served from the prompt cache. A variant that ran against a warm cache has an advantage over one that ran cold, and part of its lead in cost and latency is then a product of run order. A comparison in which the shares differ materially should be flagged.

*Episodes under variant A take longer. Is the model slow?*

An episode total, covering one whole agent task, cannot say. A slow tool and a slow model look identical at that level. The eval needs tokens, cost and timing for every model call and every tool call to tell them apart.